**Does Claude Code hit IAM Identity Center every time it sends a request to Amazon Bedrock?**

Not by default. Claude Code resolves the AWS default credential provider chain once and holds the result in memory. Credentials with an expiration are reused until five minutes before they expire. Credentials with no expiration are reused for one hour. For an SSO-backed profile, this works out to about one credential request to IAM Identity Center per credential lifetime. A credential error from the API empties the cache early, and setting `CLAUDE_CODE_SKIP_AWS_CRED_CACHE=1` switches to resolving the chain on every request. An Amazon Bedrock API key isn't cached this way, because it doesn't use the chain.